**Adding browser control without listing each action yourself**

To give Claude browser use or computer use through the Claude API, a developer adds one item to `tools` and leaves out `name`. That item stands for several member tools, and the membership is fixed. When configuring it, keep in mind that `defer_loading` is specified member by member, while `allowed_callers` and `cache_control` sit on the item as a whole. This kind of declaration is called a client toolset.